**How do I approve or reject, in my own code, the Bash commands the model wants to run outside the sandbox? TypeScript Agent SDK.**

Supply a `canUseTool` handler that checks the `dangerouslyDisableSandbox` flag the model sets on such requests. `isCommandAuthorized` below is a function you write.

```typescript
import { query } from "@anthropic-ai/claude-agent-sdk";

for await (const message of query({
  prompt: "Deploy my application",
  options: {
    sandbox: { enabled: true, allowUnsandboxedCommands: true },
    permissionMode: "default",
    canUseTool: async (tool, input) => {
      if (tool === "Bash" && input.dangerouslyDisableSandbox) {
        if (isCommandAuthorized(input.command)) {
          return { behavior: "allow" as const, updatedInput: input };
        }
        return {
          behavior: "deny" as const,
          message: "Command not authorized for unsandboxed execution"
        };
      }
      return { behavior: "allow" as const, updatedInput: input };
    }
  }
})) {
  if ("result" in message) console.log(message.result);
}
```

Approved commands get full system access, so validate carefully. The handler judges only requests it receives; some skip it, such as those approved by an allow rule like `Bash(curl *)`.